Create-from-scratch modeling in step 7 of `rfq-to-quote`, part of the Claude for Manufacturing plugin, always takes place in a new document that the step creates itself. The document is named for the inquiry, line and revision, and its name is reported:

```
<inquiry>_L<line>_<part>_R<rev>
```

The step never builds in a document that holds anything else, or in a customer's file. The rule applies even when the open document is empty, because that document is the user's and a replayed script has been seen to land geometry in an "empty" one.